# Memo to a new Agent Skill author

Welcome to the team. You will be writing Agent Skills: instructions, held in a `SKILL.md` file with optional additional files, that act as additions to a Claude model. We judge each one on three qualities. It should be concise, it should be well-structured, and it should have been tested with real usage. The purpose of all three is that Claude can discover the Skill and then use it effectively.

New authors usually ask about length first, so here is how loading works.

1. At startup, Claude has only the metadata of every Skill pre-loaded, which means each name and description.
2. Claude opens `SKILL.md` when that Skill becomes relevant, and not before.
3. Additional files are read only as needed.

Some tokens in a Skill therefore cost nothing up front. Do not take that as permission to ramble in `SKILL.md`. From the moment the file is loaded, each of its tokens competes for the context window, which you should treat as a public good. The other occupants are the system prompt, the conversation history, the metadata of other Skills and the request that the user actually made.

Start from the assumption that Claude is already very smart, and write down only the context it lacks. Before a draft goes to review, put three questions to every piece of information in it:

- "Does Claude really need this explanation?"
- "Can I assume Claude has this information?"
- "Does this paragraph justify its token cost?"

A paragraph that fails these questions should be cut. After that, try the shortened Skill on real tasks, since testing is one of the three qualities.